One exception handler wraps the whole turn in an auto repair shop's estimate bot. Claude asked for a click, some typing and a screen capture. The typing timed out, and the handler reported all three steps as broken, although the click had worked.

Several `tool_use` blocks in one response from the computer use toolset (`computer_toolset_20260801`, Messages API) form a batch action. When one fails, the application stops and doesn't run the remaining blocks, yet it still answers each of them. Actions that succeeded earlier get their normal results. The failed one gets `is_error: true` with text describing what went wrong:

```json
{
  "type": "tool_result",
  "tool_use_id": "toolu_01Ppr3sZ3TnE9m6VUu4RyH2K",
  "toolset_name": "computer",
  "is_error": true,
  "content": "Typing timed out; the estimate window stopped responding."
}
```

The click therefore returns `OK`. The unrun screenshot gets `is_error: true` with exactly `Not executed: an earlier computer action in this turn failed.`